**`hook was skipped. "<mod>" runs first and sent the event on past it.`**

This Claude Code message reports that a hook didn't run because a mod, whose name appears in quotes in place of `<mod>`, runs first and sent the event on past the hook. What to do depends on your user settings. If you listed the quoted mod in the `prependPlugins` setting there, change that mod. If you didn't list it, ask your administrator.